**"Token Expired" with the Zoom Team Chat API**

"Token Expired" is one of the cases in the OAuth troubleshooting guide for the Zoom Team Chat API, included in the partner-built Zoom plugin in Anthropic's knowledge-work-plugins repository. The guide says to refresh an expired access token using the refresh token, the OAuth credential that serves to obtain a new access token. If that refresh fails, the user likely needs to reauthorize.